A warehouse software developer started with simple prompts through `query()` in the Claude Agent SDK for Python. Now she wants a back-and-forth conversation, she wants Claude to call her own stock-lookup function, and she wants a check of hers to run at set points while the agent works.

`ClaudeSDKClient` is the right choice for all three. It supports bidirectional, interactive conversations with Claude Code and, unlike `query()`, it additionally enables custom tools and hooks. Both can be defined as Python functions.

A custom tool is a function offered to Claude, which Claude invokes as needed, and her stock lookup fits that role. A hook is a function that the Claude Code application, not Claude, invokes at specific points of the agent loop, and her check fits that one. The class is imported with `from claude_agent_sdk import ClaudeSDKClient`.